A paging loop that stops at the first empty or partly filled page can miss chats in the Claude Compliance API. The List chats endpoint, `GET /v1/compliance/apps/chats`, may return fewer than `limit` entries, or zero, while more records may still remain. The field to check is `has_more`. As long as it reads true, the response also carries `last_id` and `first_id` values, even when `data` is empty, so the loop can continue.